**`anthropic/maxResultSizeChars` and `MAX_MCP_OUTPUT_TOKENS`**

For text content, the `anthropic/maxResultSizeChars` annotation on a Model Context Protocol (MCP) tool works independently of `MAX_MCP_OUTPUT_TOKENS`, the environment variable that sets the maximum MCP output tokens in Claude Code. A server author declares the annotation in the tool's `tools/list` entry, and people using that tool have no need to raise the variable for it. Image data is the exception: a tool that returns images remains subject to the `MAX_MCP_OUTPUT_TOKENS` token limit.